Sound engineers at a radio network are about to get an internal show-notes generator. Its developer promised the team lead that past requests could be looked over afterward, and he assumes that choosing a storage bucket was enough to guarantee it.

One more condition applies in a workspace that uses Enterprise Frontier Safeguards (EFS), in beta on Claude Platform. The Compliance API, which records the organization's activity, has to be on when a request is sent. A request sent while it's off has no Transcript, so the team can't review that request later.

Accepting the EFS terms turns the Compliance API on for the organization. The developer should still check that it is on before sending any requests, and it should stay on. To have Transcripts delivered to the company bucket for reading, select the bucket under **Safety Case and Transcript storage** in the Claude Console.